**Bringing a terminal prompt and session cost info into Claude Code**

Session cost info became part of the status line input in version 1.0.85 of Claude Code, Anthropic's agentic coding tool. The feature receiving that input is older. Users who wanted their own terminal prompt inside Claude Code got it in version 1.0.71, which added a customizable status line set up with the `/statusline` command.